# Amazon Bedrock and Linked Cloud Accounts: Where the Link Begins

For a team that uses Claude on Amazon Bedrock, the purpose of the link decides where the work starts. A linked cloud account is an AWS account, Google Cloud project, or Azure subscription that an organization has proved it administers, which lets its Anthropic programs apply there.

The standard route runs through Anthropic's Verification Portal. It suits a team that sends user profile IDs from Amazon Bedrock, as it does a team sending them from Claude Models on Google Cloud (Google managed). It also suits an organization that begins using Claude in an additional account, project, or subscription and wants the same programs there.

Enterprise Frontier Safeguards (EFS) and zero data retention (ZDR) on Bedrock are exceptions, because those links start from AWS. EFS has its own instructions, "Enterprise Frontier Safeguards on Amazon Bedrock". ZDR splits by beneficiary:

| Who ZDR on Bedrock is for | How to begin |
| --- | --- |
| Your end customers | Follow "Set up ZDR for your end customers" |
| Your own company | Ask your Anthropic account team how to start |

Data retention also affects timing. Before linking an account that already has ZDR or a data retention exemption, contact your Anthropic account team. Do the same if you offer ZDR to end customers.

One other exception to the standard route lies outside AWS. When your customers reach Claude through your product on Claude in Microsoft Foundry, you leave the Azure subscription unlinked, and your account team links your Foundry organization.